**Does unused Agent SDK credit carry over?**

*I'm on Claude Pro and spent just $5 of my $20 Agent SDK credit this cycle. I have a big project coming up, so will I start next month with $35?*

You'll start with $20. The monthly Agent SDK credit, which covers Claude Agent SDK usage for eligible Pro, Max, Team, and Enterprise users starting June 15, 2026, resets at the start of each billing cycle. Anything you haven't spent doesn't roll over, so the remaining $15 won't be added to the next cycle. The reset follows your billing cycle, which makes that the period to plan around. Holding back this month won't build a larger balance for your project.